A logistics team is moving its route-explanation service into pods on Azure Kubernetes Service (AKS). They had planned to mount a Claude API key, but would prefer that the pods sign in through their Microsoft Entra tenant.

Entra Workload Identity is the Entra-mediated path to the Claude API for AKS pods, used with Anthropic's Workload Identity Federation. It federates a Kubernetes service account with a user-assigned managed identity, so a pod running as that account can obtain an Entra token.

Kubernetes projects a service account token into the pod as a file, and the environment variable `AZURE_FEDERATED_TOKEN_FILE` holds its path. The AKS cluster's OpenID Connect (OIDC) issuer signs this token, and Entra does not issue it. On this path the service therefore redeems the projected token for an Entra-issued access token first, and presents that one to Anthropic.